On Tuesday morning, admin Rafael rewrote the custom instructions for his marketing team's Claude setup and added a connector to their analytics service. A copywriter, still working in Monday's thread, reports that Claude can reach analytics but ignores the new style instructions.

That split is expected in Claude Tag, which is Claude working inside Slack channels. A thread locks in its skills, plugins, and custom instructions when it starts, and a running thread keeps that set. Connectors, which link Claude to an organization's systems, and domain rules are enforced on each request, so one that an admin adds mid-thread works in a running thread.

The fix is to start a new top-level thread with `@Claude`. A new thread picks up every kind of change, so Rafael tells the team to begin one after any configuration change.